Jorge's development server has an Azure managed identity, and he wants to know whether Claude will use it. He works through an SSH remote session in Claude Desktop on third-party (3P), where the Claude Code engine runs on the server, and his organization uses a Microsoft Foundry API key.

For model requests it won't. Unless the host's launcher starts Claude Code, or the configured credential kind needs an AWS or Google sign-in on the host, Claude Desktop passes the session's credential to the remote engine. The engine then doesn't use these on the host for model requests: an AWS profile, SSO cache, or instance or container role; an Azure CLI sign-in or managed identity; or Google application default credentials.

Other activity is different. Commands, hooks, and local MCP servers on the host run as the SSH user and may be able to use those credentials.